`show_content` is a read-only tool in the Claude Academy connector, which links Claude to Anthropic's free learning site at academy.claude.com. Its job is to show one item from the site. Where the app supports it, the item is shown as a card, an interactive display that the user can read in place.